**We run Entra with Conditional Access device policies on a mix of Windows, Mac and Linux. Can Claude Desktop's Vertex Workforce Identity sign-in satisfy them?**

On Windows and macOS it can. In Claude Desktop on 3P (since 1.25927.0), set `inferenceVertexWorkforceAuthFlow` to `broker`, which runs the sign-in through the OS Microsoft Entra broker: Web Account Manager on Windows, Company Portal on macOS. This flow can satisfy Conditional Access device and token-protection policies. It does not work on Linux.

`broker` needs Microsoft Entra ID. Set the `issuer` attribute in `inferenceVertexWorkforceOidc`, the object describing your identity provider, to:

```
https://login.microsoftonline.com/{tenant-id}/v2.0
```

You also need to add the broker's redirect URIs to your Entra ID application registration.